**Q: I put an Excel template in my skill, and Claude says in Chat that it can't open it. We're on Claude Desktop for Claude for Government. Did I build the skill wrong?**

Not necessarily. To open Word, Excel, and PowerPoint files inside a skill (the instructions and resources Claude loads for a matching task), Claude in Chat needs the feature called **Advanced file analysis in Chat**.

Start by waiting a few minutes and trying again, because part of that feature downloads in the background and may not be ready yet. If Claude still can't open the spreadsheet after that, ask your administrator. The same steps apply to a Word document or a PowerPoint presentation in the skill.